Siobhan asked Claude to update her team's billing code, and Claude replied that it couldn't reach the repository. Her admin has now granted it, and she is about to type "try again" in the same Slack thread.

Claude Tag has a specific next step for this moment. After a GitHub repository is granted, start a fresh thread in the channel and name the repository in the first message. Siobhan leaves the old thread and posts a new message such as: "In the billing-service repository, update the invoice rounding logic and open a pull request."

Naming it matters because a grant makes the repository available without cloning it. A session starts with no repositories checked out, and Claude clones one when the request names it or when someone in the thread says which repository to add.